Manual annotation is the recommended step when scANVI, after mapping an unannotated query dataset onto an annotated reference, assigns many cells their labels with little confidence. The stated cause is that the query holds novel cell types, and the cells to annotate by hand are the ones whose predictions scored low. This diagnosis and remedy come from the scvi-tools skill in Anthropic's bio-research plugin, whose label transfer reference lists the problem as "Many low-confidence predictions".